A `ValidationException` about the retention mode is the failure signal when you test a model for zero data retention (ZDR) on Amazon Bedrock. The test comes after the account's retention mode is set to `none`, and it applies to every model that the earlier `allowed_modes` check on `bedrock-mantle` couldn't find. Send each one a test request. On seeing this exception, restore the previous mode and contact your Anthropic account team. An answer from Amazon Bedrock shows that the account can use the model with ZDR.